`/tags` is the command for adding a spend tag to a Claude Enterprise chat or session. It works in a chat, in a new Cowork task, and in the Claude Code terminal or VS Code (2.1.345 or later). Clicking "+" in the message box and selecting "Tags" is another route, and a Cowork task that's already running is tagged from the menu on the task's name. A chat holds up to five tags with one value each. Tags apply from the next message. Wait for Claude to finish before changing one, or the rest of that work may count under the new tag.